**New to this. What do I need set up before I can send coding tasks to Claude Code from Slack?**

According to Anthropic's December 8, 2025 announcement of the Claude Code and Slack integration, you start by making sure the Claude app is installed in your Slack workspace, which is done through the Slack App Marketplace. Once it is installed, you authenticate with your Claude account. From then on you can mention @Claude in Slack for coding tasks. One more requirement applies: you need access to Claude Code on the web, because Claude depends on that access to route coding tasks from Slack into a Claude Code session.